A backend developer has several Claude Code sessions open on a migration and keeps losing track of which one is waiting for her answer. She also wants one session to keep going until the test suite passes, without her typing "continue" each turn.

Claude Code 2.1.139 added a feature for each need. Agent view, released as a Research Preview, is a single list of every Claude Code session, whether it is running, blocked on the user, or done. She opens it from the terminal:

```bash
claude agents
```

For the second need, the `/goal` command sets a completion condition, and Claude keeps working across turns until that condition is met. It works in interactive mode, with `-p`, and in Remote Control. While it runs, an overlay panel shows live elapsed time, turns and tokens.